Every route in Marcus's box-and-arrow chart looks equally important. He heads customer onboarding at a software company, and his chart gives no hint that most customers take one route while only a few drop out. He has been penciling percentages next to the arrows.

Claude can transform his process documentation into an interactive Sankey flow diagram, where each path is a flowing band and the band's width shows the volume on that path. In one example for a customer onboarding process, Claude drew a primary path at 62% as the widest band, an alternative path for data prep at 23%, an enhanced path for premium service at 12%, and an exit path at 3% as a thin band showing drop-off. Marcus uploads his playbook and asks Claude for a Sankey diagram showing how customer volume distributes across the paths.